Getting expert feedback into an agent's prompts and skills requires a way for non-coders to comment and a score that holds up from one round to the next. In the setup described in the December 2026 playbook from Anthropic's forward deployed engineering team, expert comments go to an agent that drafts prompt or skill changes for an engineer's review, and each fix turns into another eval case. The two pieces the engineers usually recommend for this are a simple review UI for subject matter experts and an evaluation harness, where a single command runs, grades and scores all test cases.